**What changes in the response after a web search upgrade?**

*Before I bump my Claude API web search tool to `web_search_20260209` or newer, is there anything my response parser should be ready for? It throws on unknown block types.*

Add a case for `code_execution_tool_result`. It is a block of code execution output, and it can appear whenever another tool in the request lists code execution in its `allowed_callers`. `web_search_20260209` and later versions do that by default, so the upgrade alone makes the block possible.

Treat it as optional, since it is possible and not guaranteed. When you read its contents, note that an `encrypted_code_execution_result` inside it has `encrypted_stdout` instead of `stdout`.